**Q: I run engineering for a marketplace, and our sellers want an agent that edits prices and campaigns. How does Anthropic suggest gating those edits?**

In the merchant agent described in Anthropic's commerce agents guide (September 2, 2026), every write tool produces a staged change with a server-generated ID. `apply_change` succeeds only for IDs approved through a real surface: a button in the operator's portal, a confirmation in the CLI, or the platform's own tool-approval prompt when the agent runs on Managed Agents. Guardrails are checked again at apply time against current limits, not the limits in force when the change was staged. The model's most dangerous action is to propose, and approval routes through the maker-checker flow, where one party proposes and another approves, that the business already uses for that kind of change.